A reliability engineer is looking at a gearbox that failed and wonders how much play in a shaft is acceptable. One could guess from how the machine was running beforehand, or look up the figure that the maker published. The evidence-sources reference of the breakdown-diagnosis skill, part of Anthropic's Claude for Manufacturing plugin, settles which wins: "A manufacturer's stated tolerance beats an inference every time." Tolerances are among the things that the reference says a manufacturer's manual contains, along with troubleshooting trees keyed to fault codes and specified procedures. So when the manual states a tolerance, the skill's guidance puts that stated figure ahead of any value reasoned out from other evidence. This holds even though the manual is ranked fifth of the skill's five evidence sources, which are listed in order of value.